A bookkeeper whose laptop hasn't been updated in a while tries to let Claude run a task without step-by-step approvals and gets `Auto mode needs a newer version of Claude Code`. Her firm provides Claude Desktop on third-party (3P) through an LLM gateway, and she isn't sure what to update.

Although the message names Claude Code, the app to update is Claude Desktop. The built-in safety check for Auto mode has ended, but her earlier version of Claude Desktop still tries to use it. Updating Claude Desktop to 19.9903.1 or later resolves the error. If the firm's IT staff can't roll out the update right away, she should do two things in the meantime: work in **Manual** mode, and avoid asking Claude to use a browser or the preview pane.